**What becomes of half-written text when Claude refuses midway: streaming vs. not**

*We call the Claude API both ways with the server-side fallback beta, and I expected identical handling.*

The two modes differ. Without streaming, the first model's partial output is left out of `content`, which holds the `fallback` blocks and then the fallback model's content. The fallback model begins without that output. You still pay for it, and it appears in `usage.iterations`.

On a stream, nothing already delivered is taken back. The fallback model carries on from the first model's `text` blocks. Other block types remain in `content`, but it doesn't read them. A streamed request with a schema might get no fallback at that point.

If the request enables Resumable Messages, separate rules determine which blocks stay in `content`.